**Q: I want a JPEG of every page in my PDF using pypdfium2. I assume I have to look up the page count first and then index each page by number?**

No, that step isn't needed. A pypdfium2 `PdfDocument` can be iterated directly, and `enumerate` supplies the index for naming files. The PDF skill reference in Anthropic's anthropics/skills repository does it this way:

```python
import pypdfium2 as pdfium

pdf = pdfium.PdfDocument("document.pdf")
for i, page in enumerate(pdf):
    bitmap = page.render(scale=1.5)
    img = bitmap.to_pil()
    img.save(f"page_{i+1}.jpg", "JPEG", quality=90)
```

Each page is rendered at `scale=1.5`, converted to a PIL image with `to_pil()`, and saved as a JPEG with `quality=90`. The `i+1` in the filename makes the first file `page_1.jpg`.